Delete rules in the Claude Skills API reverse once requests stop sending the `skills-2025-10-02` beta header.

| Operation | With the header | Without the header |
| --- | --- | --- |
| Delete an Agent Skill | 400 error while any version exists | Removes the Skill and all of its versions |
| Delete a Skill's only version | Allowed, leaving a Skill with no versions | 400 error |

When the current API rejects removal of the sole version, upload a replacement version first, or delete the whole Skill.